**Porting "clear the deployment's cap" between languages**

Removing the spend cap from a Claude Managed Agents (beta) deployment means sending an explicit null. Several languages use their ordinary null: Python writes `budget=None`, TypeScript `budget: null`, Ruby `budget: nil` and C# `Budget = null`, while the CLI takes `--budget null`. Java calls `.budget(Optional.empty())` and Rust calls `.budget(Nullable::Null)`. Two are easy to get wrong. Go:

```go
Budget: param.NullStruct[anthropic.BetaManagedAgentsBudgetLimitParam]()
```

PHP:

```php
requestOptions: ['extraBodyParams' => ['budget' => null]]
```

All of them correspond to `"budget": null` in JSON, after which the deployment's budget can be set again.